**Connection method in Claude Code gateways**

The connection method is the way a developer links Claude Code to an LLM gateway. It determines the model IDs, `anthropic-beta` values, and request fields that Claude Code sends, along with the defaults it applies. From the gateway's side there are three client behaviors:

- Amazon Bedrock or Google Cloud's Agent Platform format
- Anthropic Messages format
- Sign-in to a Claude apps gateway, Anthropic's self-hosted gateway